Some legal references are stable and widely known enough that they probably have not changed: that Regulation (EU) 2024/1689 exists as the EU AI Act, for instance, or GDPR Art. 22 taken as a concept. Checking them ranks lower in priority, though verification is still expected before anyone certifies the work. When Claude cites such a reference from model knowledge while triaging an AI use case, the label it is told to attach is `[settled]`, as defined by the use-case-triage skill in the ai-governance-legal plugin of Anthropic's claude-for-legal repository.